Team-level attribution is as specific as Access Transparency gets about the people at Anthropic who view an organization's covered content. No employee is named on an `anthropic_access` event in the Compliance API Activity Feed: the `actor` object reads `{ "type": "anthropic_actor", "email_address": null }` on all of them, so that object can't distinguish one reviewer from another. What the event does report is the responsible Anthropic team, for example `Safeguards`. The string that carries the team is `accessor_department`.